**Seeing why an assigned task cannot move yet**

Kofi maintains a dashboard for several agents that share a to-do list on a website migration. A task would show as started while its prerequisites were unfinished, and he worked out the dependencies by hand. Results from helpers launched by other helpers were also thin.

Version 0.3.353 of the Claude Agent SDK for TypeScript addressed both. It added an optional `openBlockers` field to the TaskUpdate tool's `tool_use_result`. With agent teams on, the field lists the IDs of unfinished tasks that block the task TaskUpdate assigned or started. Because it is optional, Kofi's code handles its absence.

The same version added `tool_use_result` to the result of a subagent that another subagent started. His dashboard reads that field for nested helpers and shows the IDs from `openBlockers` as a "waiting on" list beside each task.